**Q: We're on Azure and plan to use Claude through Microsoft Foundry, but we haven't deployed anything yet. Can I link the account for CVP now and deploy later?**

The deployment has to come first. To link Azure for Anthropic's Cyber Verification Program (CVP), deploy a Claude model in Microsoft Foundry before you run the commands that the Verification Portal shows.

You'll need two identifiers: your subscription ID and your directory (tenant) ID. Open Linked accounts in the Verification Portal, select "Link account," choose Azure, and enter both. With the Claude model deployed in Foundry, run the commands shown, select "I've granted access," and then select "Verify." Finish by choosing "Cyber Verification Program" and clicking "Apply" on the Programs page.